Writing a document directly on the Miro canvas from Claude Code is the job of the `/miro-doc` skill. Laying information out as a structured table calls for a different one, `/miro-table`. A user gets both through the Miro plugin, the Claude marketplace plugin that links Claude Code with Miro boards and bundles these custom skills.